# Choosing a minimum TypeScript Agent SDK version for `user_message_uuid`

`user_message_uuid` echoes the `uuid` of the message a Claude Code turn is answering. Its coverage grew over several releases of `@anthropic-ai/claude-agent-sdk`, so choose the minimum version by the behavior your application depends on.

| You depend on | Minimum version | Earlier behavior |
| - | - | - |
| An echo on any result | v0.3.216 | No result had the field |
| An echo on error results | v0.3.246 | Error results lacked it |
| An echo on the turn's first reply | v0.3.246 | Not available |
| An echo on every `thinking_tokens` frame | v0.3.260 | Not available |
| An echo on every result of a turn that answered your message | v0.3.265 | The success result of a turn started by a regular message lacked it if the turn sent no API request or ended with a deferred tool call |
| An echo of a message sent with `isSynthetic: true` | v0.3.265 | Synthetic turns echoed nothing |
| A new echo when the answered message changes mid-turn | v0.3.265 | One reply frame per turn had the field |
| Both first-reply frames with `includePartialMessages` | v0.3.269 | Only the first non-`ping` stream event had it, or the first assistant message when nothing streamed |

**If you only match results,** v0.3.265 closes the gaps, provided each message has a `uuid`.

**If you show thinking progress per message,** v0.3.260 lets you attribute it before the first reply.

**If you send synthetic messages,** two v0.3.265 rows work together. Such a turn first answers the synthetic message, then switches when Claude Code picks up a regular message (one without `isSynthetic: true`) between tool calls. The first reply after the switch carries the new `uuid`.

**If you use `includePartialMessages`,** v0.3.269 marks both the first assistant message and the first stream event whose `event.type` isn't `ping`.